Automatic caching for the Messages API is switched on by a single `cache_control` field in the request body. Anthropic launched it on February 19, 2026 on the Claude API and Microsoft Foundry. Once the field was present, the system cached the last cacheable block by itself and moved the cache point forward as the conversation grew. No manual breakpoint management was required.